**Q: I'm new to Claude Code mods and just want to see Blast Radius in action once, without installing anything permanently. How do I do that?**

Load it for a single session with the `--plugin-dir` flag. Blast Radius is a Claude Code mod that pauses risky shell commands and shows what they would change. First clone the claude-code-playground repository and move into the mods folder:

```bash
git clone https://github.com/anthropics/claude-code-playground.git
cd claude-code-playground/claude-code/mods
```

Next, check the plugin, then start Claude Code with it loaded:

```bash
claude plugin validate ./blast-radius
claude --plugin-dir ./blast-radius
```

To see it work, ask Claude to run something risky in a throwaway repo, for example "delete the build folder with rm -rf build". Claude Code 2.1.287 or later is required.